`anthropic` 1.x was kept intentionally close to the final 0.x release of the Claude API's Python SDK. No method was restructured, and developers have no new pattern to learn. The upgrade still requires edits, because long-deprecated surface was removed, `httpx2` replaced `httpx`, and Python 3.10 became the minimum. Almost all of those edits are mechanical, though not every one.